Two outputs of a termination review trigger a role check in Anthropic's employment-legal plugin: a "Go" recommendation, and a checklist for the day of termination that is marked ready. Before producing either one, Claude is instructed to look up the user's Role under `## Who's using this` in `~/.claude/plugins/config/claude-for-legal/employment-legal/CLAUDE.md`, looking for the value Non-lawyer. The `termination-review` skill in the claude-for-legal repository calls this step its consequential-action gate for terminating an employee.